**Finding out that an S3 mount or copy failed on Amazon Bedrock**

Suppose a Claude Managed Agents session on Amazon Bedrock, created with the beta `POST /anthropic/v1/sessions` endpoint, has an `s3_mount` or `s3_object` resource, and the mount or the copy does not succeed. The same question arises if the `working_directory` cannot be created. In such a session these failures are reported as events of the kind `session.error`. Keep in mind that such an event may also describe some other cause.